**Estimating the cost of changing models mid-conversation**

Wen runs a small agency whose TypeScript Agent SDK assistant holds very long conversations. He wants to show staff what moving a conversation to another model would cost, and his current estimate multiplies a character count by a guessed rate.

The `PreModelSwitch` hook, which fires before a requested model switch takes effect, delivers an estimate of what re-sending the conversation to the new model costs. `PreModelSwitchHookInput` holds it in five fields: the number `context_tokens`, the boolean `prompt_cache_warm`, `cache_ttl` (`"5m"` or `"1h"`), the number `estimated_cache_write_usd`, and `pricing` (`"configured"`, `"catalog"` or `"default"`).

```typescript
function costNote(input: HookInput) {
  if (input.hook_event_name !== "PreModelSwitch") return;
  return `${input.context_tokens} tokens, about $${input.estimated_cache_write_usd} ` +
    `(cache warm: ${input.prompt_cache_warm}, TTL ${input.cache_ttl}, pricing ${input.pricing})`;
}
```

All five fields are required on this input. They are estimates, so Wen labels the dollar figure as approximate.